# Code review: a release checklist for a Claude plugin

A pull request adds these release notes for a plugin bound for the Claude plugin directory:

```text
1. Run: claude plugin validate ./your-plugin
2. If it passes, the plugin meets the directory's requirements.
3. Open the developer portal and submit.
4. If the form lists no findings, we're clear.
```

**Line 1.** Fine, but mark it optional. Of the three pre-submission steps, this Claude Code command is the one that can be skipped. The other two are selecting **Validate** in the developer portal, and then reading the report and fixing everything marked **Blocking** before submitting.

**Line 2.** This is incorrect. A pass from `claude plugin validate` shows only that the files are well-formed. Directory requirements, for instance having a README and a license or using a name that isn't taken, are outside its scope. The portal's **Validate** button is what tests them.

**Line 3.** Please spell out the validation path: open claude.ai/directory/manage, select **Submit new**, pick **Plugin bundle** at the prompt **What would you like to submit?**, enter the repository on the **Source** step, and select **Validate**. That runs every directory check against the repository, and the report arrives before anything is submitted, with a result for each finding and a fix for many of them.

**Line 4.** An empty list can also mean failure. Some repository problems halt validation before a report exists, and the form then displays a lone error such as **Couldn’t validate that repository** with no findings. The plugin pre-submission checklist marks these checks as "Validation stops". Reword the line to require an actual report with no **Blocking** findings.